**Command hooks for finer control than a prompt hook**

A command hook in Claude Code is a user-defined shell command that receives the event's JSON input on stdin and can return a decision. It is the option to use on any event when a prompt hook (`type: "prompt"`) does not give enough control. Where a prompt hook's model answers with `ok`, `reason` and `impossible`, a command hook can use the decision control fields defined for each event, such as `permissionDecision: "deny"` on `PreToolUse`.